**Which schema references an MCP validator may follow**

While validating or processing a Model Context Protocol (MCP) tool schema, an implementation may follow a reference that stays inside the document, either a JSON Pointer like `#/$defs/Foo` or an internal `$anchor`. Every other target counts as a network URI and cannot be fetched unless an operator has explicitly acted to allow it. The purpose is to prevent server-side request forgery (SSRF) through a tool definition. This limit on `$ref` is a MUST NOT in SEP-2106, the proposal dated 2026-01-06 that holds Final status.